**The `part` field of notebook reads (TypeScript Agent SDK)**

`part` is an optional field of `file` in the `"notebook"` variant of `FileReadOutput`, the type that the `Read` tool returns in the TypeScript Agent SDK. It is set when `cells` holds only some of a notebook too large to read whole. The object has two numbers, `firstCell` and `totalCells`.

```typescript
type NotebookRead = {
  type: "notebook";
  file: {
    filePath: string;
    cells: unknown[];
    part?: { firstCell: number; totalCells: number };
  };
};
```